Work out all the permissions your integration needs before asking for credentials to tag claude.ai projects, because scopes cannot be added after an Admin API key exists. The request goes to your primary owner, who must create the key in claude.ai within the same organization where the projects live. The result is an Enterprise Admin API key, which the Claude Enterprise project tag endpoints (beta) require.